When a request to validate an external key returns HTTP status 403, the place to look in the response body is `error.details.error_code`. Beyond the general HTTP errors possible for every Claude API method, the Validate External Key endpoint in the beta organization API has a specific code that arrives with a 403 and shows up at that location: `sandbox_egress_restricted`.